An IT lead at an engineering consultancy notices that some staff run Claude Code without the company's rules. One never signed in, and another signed in to a different organization. He wants the company sign-in to be mandatory.

The Enterprise Admin Console can't enforce that. Its settings apply only while a developer is signed in to the organization, and a sign-in lasts up to about a month. With no file on the computer, a developer is free to choose another organization or skip the sign-in.

Requiring the sign-in takes a small managed settings file on the computer, because such a file applies to every session there. It has a cost: the file that requires the sign-in also stops Claude Desktop from working on that computer. He should check who uses Claude Desktop before deploying it.